During a two-day hackathon, a sponsor's demo app used Claude, and the organizer wants a minute-by-minute chart for the recap post. The developer's existing query has only a start time.

Two rules of the Usage and Cost Analytics API (beta) matter here. `time_bucket_width` splits results into UTC buckets of `1m`, `1h`, or `1d`, and whenever it is set, `ending_at` is required. With `1m`, a request can span at most 24 hours rather than the usual 31 days. The two days need two requests, the first being:

```
GET /v1/organizations/analytics/usage?starting_at=2026-09-12T00:00:00Z&ending_at=2026-09-13T00:00:00Z&time_bucket_width=1m&order_by=time&order=asc
```

The second runs from `2026-09-13T00:00:00Z` to `2026-09-14T00:00:00Z`. Both carry `anthropic-beta: analytics-usage-cost-2026-08-24` and an `anthropic-version` header. Hourly buckets (`1h`) would fit the event in one request, still with `ending_at`.